An HR coordinator named Samuel asks Claude to write something for staff in a format his office invented, and he gives almost no detail about what it should look like. He wonders whether Claude will simply guess at a layout.

If Claude is working with the internal-comms skill from Anthropic's anthropics/skills repository on GitHub, its instructions address this case. The skill normally has Claude identify the type of communication and load a matching guideline file from its `examples/` directory, such as `examples/faq-answers.md` for frequently asked questions. It adds this rule: "If the communication type doesn't match any existing guideline, ask for clarification or more context about the desired format." When Samuel's request matches no existing guideline, the skill therefore tells Claude to ask him what format he wants.